AI Fluency for Scientists (beta) on Claude Academy sets three learning outcomes. By the end of the course, a learner can get help analyzing sensitive data without sharing the data. The learner can also ask for answers that can be checked, with the code, assumptions and sources shown. The third outcome is the ability to hand off a whole workflow and test whether the result can be trusted.